Developers who want a coding agent to help debug a Meta VR app, analyze its performance or set up a project can find agent skills for that work in the Claude marketplace. The same set of skills is described as covering store submission checks, metavr device workflows, integration of the Spatial SDK and the Platform SDK, and workflows in Unity and WebXR. These skills for Meta VR and Horizon OS development are packaged as the plugin named Meta VR.